# Design note: a color picker step for a branding assistant on the Claude Agent SDK

**Context.** Our branding assistant is built on Anthropic's AskUserQuestion HTML previews demo, written in TypeScript. We want a step in which the user sets a color with a picker and adjusts a slider.

**Why `AskUserQuestion` does not fit.** This tool lets Claude ask clarifying questions, and it suits a choice among a few named alternatives. It tops out at 4 options per question, and each label is a short string. A color picker and a slider produce a richer kind of answer.

**Decision.** We will define a custom tool in the Claude Agent SDK whose input schema matches what the interface collects. That is the route for sliders, color pickers and multi-field forms. Palette and typography questions with four or fewer choices stay on `AskUserQuestion`.

**Where the code runs.** The SDK launches the Claude CLI as a subprocess, which places `query()` and its `canUseTool` callback on the server. The picker lives in the browser, so the WebSocket that the demo uses to link the two sides remains necessary.

**How the server waits.** For `AskUserQuestion`, the server sends the question to the browser, saves a promise resolver in a `Map` and awaits inside `canUseTool`. When the reply arrives it resolves the promise and returns the following, after which the SDK resumes:

```ts
{ behavior: "allow", updatedInput: { questions, answers } }
```

The custom tool follows an identical round-trip pattern, with the server holding a promise open until the browser resolves it.